**Reviewer's checklist: is a `/claim-chart` deliverable complete?**

This checklist tracks what the `/claim-chart` skill, in the Litigation Counsel plugin of Anthropic's claude-for-legal repository, requires of Claude in its patent and civil modes.

**Header**
- The work-product header appears first. It comes from the `## Outputs` section of `~/.claude/plugins/config/claude-for-legal/litigation-legal/CLAUDE.md`.

**Markdown table (always required, in either mode)**
- There is one table for each claim, defense or patent claim per target.

**Material after the table, in this order**
1. Defenses and thresholds come first. A patent chart flags invalidity, indirect and willfulness issues. A civil chart flags affirmative defenses and, pre-pleading, Iqbal/Twombly issues.
2. The priority output comes next. It is called the gap list in civil mode and the needs-evidence list in patent mode.
3. A "what cuts which way" summary names the strongest elements and the weakest ones.
4. A conclusion line follows.
5. A citation-verification note ends the sequence.

**CSV files (always required, two per chart)**
- `[chart-slug].csv` contains the chart's values.
- `[chart-slug]_sources.csv` contains verbatim quotes, notes and pin cites, which are citations to an exact page, paragraph or line.

**Added check for civil work in the review sub-mode**

Step 6 of the civil workflow is an audit of someone else's document: outside counsel's draft, a motion to dismiss, or an opposing party's brief on a motion for summary judgment (MSJ). A complete audit answers three questions:
- For each element, does the evidence they cite actually prove it?
- Where is their chart thin?
- What is the strongest counter?